**The Wflow plugin for Claude: structure and administration skills**

Wflow is a plugin in the Claude marketplace, described in its listing as "Agent skills for wflow.com document approval workflows." The plugin requires the wflow MCP (Model Context Protocol) server, and its connection points to mcp.wflow.com.

Five skills come with the plugin: approval-paths, audit-trail, issued-invoices-import, missing-recurring-invoices and user-management. Two of them, approval-paths and user-management, deal with how an organization is set up in wflow.com rather than with individual invoices or documents.

The approval-paths skill works on approval paths, which are also called approval templates. Through the wflow MCP it can design a path, review one, export paths, edit them in bulk, create new ones and copy existing ones. The skill has four branches. The first, labeled (A), is a guided design from scratch, and it ends in an Excel file of paths.

The user-management skill covers people and their roles, again by way of the wflow MCP. It onboards users either manually or by using a template user, and onboarding can extend across multiple organizations. Roles can be created, edited or audited with it, and it also handles delegation. In short, approval-paths is the skill for the approval templates in wflow.com, and user-management is the skill for the users and roles in it.